**How the Claude API represents a unit of self-hosted work**

Each unit of work in a self-hosted environment is described by a work resource. A developer who asks the Claude API for one such unit, through the beta Get Work Item endpoint at `GET /v1/environments/{environment_id}/work/{work_id}`, receives that resource as the response body. The name of its object type is `BetaSelfHostedWork`.